# How to delete an EFS storage destination in the Claude Console

These steps apply to Enterprise Frontier Safeguards (EFS, in beta) on Claude Platform, for a customer-owned Amazon S3 bucket whose status is **Draining**, meaning that a workspace once used it and none does now. The delete is available only if Anthropic's records show that your organization uses Claude for internal tools alone. It ends Anthropic's use of the bucket, and there is no undo.

1. **Let `slab/` and `media/` empty out.** Check both prefixes at the top of the bucket and again under `safeguards-data/`. Most of their contents leave unaided a few days after the retention period ends for the last data sent there. Delete nothing before that point: you would lose data, and Anthropic gives no warning.
2. **Clear what is left.** Objects still present after that wait should be deleted without a version ID. Old versions and delete markers count as contents, so allow the lifecycle rules to clear them, which takes at least 3 days after each delete.
3. **Leave Anthropic's access alone for now.** Anthropic looks in the bucket first, so its access has to last until the delete finishes.
4. **Start the delete.** Open the Data retention page, find the row under **Storage destinations**, and select **Delete** in the row's menu. When the Console refuses, its message gives the reason.
5. **Check the row.** If it is still listed after a few minutes, select **Finish deleting** in its menu. If it is still there after an hour, contact your Anthropic account team.
6. **Remove Anthropic's access** once the row has gone, by removing the bucket's IAM roles. You can then delete the bucket itself.

The Admin API offers the same delete, and there it takes more than one call.